A product manager at a language-tutoring startup is drafting the onboarding spec for the company's Zoom App. One question is still open: should tutors be sent to a browser to grant access, or should it happen inside Zoom?

According to the In-Client OAuth example in the zoom-apps-sdk skill of the partner-built Zoom plugin (in Anthropic's knowledge-work-plugins repository), each approach has its own moment. Web redirect opens a browser and then redirects back, and the example assigns it to the initial install from the Marketplace. In-Client OAuth displays a popup inside Zoom with no redirect at all, and the example assigns it to subsequent authorizations, marking it as the best UX.

Her spec can therefore list both: a new tutor installing from the Marketplace goes through the browser redirect, while a tutor who authorizes again later sees the in-Zoom popup.